**Legacy (disabled) in Claude Tag**

**Legacy (disabled)** is a value of the **Claude Tag version** setting that stands for the earlier per-user Claude in Slack. Where it is in effect, mentioning Claude in a channel produces a notice or no reply rather than an answer. The option isn't listed everywhere: it appears only on a scope (the **Slack** page, a workspace, or a channel) that is still set to it on its own page.